**The environment of a `claude plugin eval` run**

`claude plugin eval` (Claude Code v2.1.269 or later) gives every run three temporary things: a home directory, a working directory, and a Claude Code configuration. The agent under test, meaning the Claude session that answers the case's prompt, runs in that environment as a `claude -p` child process with your plugin loaded. Cases should be written with this temporary setup in mind.